Removing a test user from a Linked billing app (Claude Platform OAuth, beta) does more than take an address off the **Test users** list. It ends every connection to your app that the person approved. During a live app's change review, those connections can include one to a customer's organization.